**Some of our hosts get a password dialog in Claude Desktop and others never do. We use Git for Windows as the SSH client. What decides it?**

With an OpenSSH client that isn't Microsoft's, Claude Desktop on Windows asks for a password, a one-time code, or a key passphrase only on a direct connection. A connection counts as direct when the SSH configuration has no `Match exec` line and gives the host none of these:

- a jump host
- `ProxyCommand`
- `KnownHostsCommand`
- `PKCS11Provider`
- `SecurityKeyProvider`

Prompts have a second requirement: a working `ssh-keygen.exe` beside the client. Compare the configuration of the hosts that never prompt against this list. Where Claude Desktop can't ask, only an SSH key that needs nothing typed signs in.